A generated trial protocol has to address departures from the plan, publication and data sharing, investigators' financial conflicts, and any remaining operational matters. In Anthropic's life-sciences repository, the clinical-trial-protocol skill assigns these to Sections 10.10 through 10.13. Publication and Data Sharing Policy (10.11) gets 40 lines, Protocol Deviations (10.10) and Conflict of Interest Policy (10.12) get about 30 lines each, and Additional Considerations (10.13) gets 20-40. Claude takes these directions from the skill's Step 4 file, `04-protocol-operations.md`.